`tool_configuration.allowed_tools` is a deprecated array of tool names from `mcp-client-2025-04-04`, the earlier version of Claude's beta MCP connector for calling remote Model Context Protocol (MCP) servers from the Messages API. The allowlist pattern replaces it. An MCPToolset in the `tools` array sets `default_config.enabled` to `false`, and each name from the old array becomes a key in `configs` with `"enabled": true`. An old value of `["tool1", "tool2"]` becomes:

```json
{
  "type": "mcp_toolset",
  "mcp_server_name": "example-mcp",
  "default_config": {"enabled": false},
  "configs": {
    "tool1": {"enabled": true},
    "tool2": {"enabled": true}
  }
}
```